`startShareScreen`, `startShareView` and `attachShareView` are the three media-stream methods around which the screen-share guide for the Zoom Video SDK for Web is organized. The guide ships in the partner-built Zoom plugin in Anthropic's knowledge-work-plugins repository on GitHub. It describes screen sharing as two distinct operations. Sending means sharing your own screen with others and uses `startShareScreen`. Receiving means viewing screens that others share and uses either `startShareView` or `attachShareView`.

```javascript
// Sending
await stream.startShareScreen(shareCanvas);
// Receiving
const element = await stream.attachShareView(userId);
```